**Meeting other people who build with Claude**

Someone who builds with Claude and wants to meet others doing the same can attend a gathering organized through the Claude Community. These gatherings take place globally, and each one is hosted by a Claude Community Ambassador, a person who builds and leads the community in a city with Anthropic's support. Anthropic calls them Claude Community Events.